# How Web Fetch works in Claude Desktop on third-party (3P)

Web Fetch is one of two web tools built into Claude Desktop. Web Search runs a search-engine query, and Web Fetch retrieves the contents of one specific URL. This passage covers Web Fetch in the Claude tab of Claude Desktop on third-party (3P).

**Where the request starts.** The fetch runs in the Claude Desktop main process on the user's device. The model contributes the target URL and nothing else: it cannot set headers, attach a request body, or supply credentials. Every request carries the app's own browser-style `User-Agent` header, which includes `Claude/<app version>`.

**The check before sending.** An administrator controls destinations with an egress allowlist, the configuration key `allowedEgressHosts`. In the Claude tab, the app compares each fetch with this list before it sends the request, and redirect targets get the same check. While the key is unset or empty, the Claude tab refuses every fetch. The exception is an organization that routes Web Fetch through its own MCP server. That server then makes the requests, and `allowedEgressHosts` doesn't limit them.

**The key's two names.** On a Claude apps gateway, and in Claude Desktop versions before 19.28495.0, the key goes by its earlier name, `coworkEgressAllowedHosts`.

**The outer layer.** Passing the allowlist does not guarantee a connection. The organization's perimeter firewall is a separate layer outside `allowedEgressHosts`, so a host that the key allows stays unreachable if the corporate network blocks it.